**Q: If I block a connector for a custom role, can people get around it by switching from the browser to the desktop app or Cowork?**

No. On Claude Enterprise plans, custom-role connector permissions are enforced on Anthropic's servers, so they apply on every Claude surface that routes connector traffic through Anthropic. Claude on web and desktop gets full enforcement, and Claude Cowork (cloud and desktop) behaves the same way: blocked connectors are hidden, blocked tools are grayed out, and the personal approval menu is limited to what the member's ceiling allows, meaning the stricter of the organization-wide tool policy and their highest role grant. The permissions don't cover connectors a member runs locally on their own machine, or Cowork deployed on a third-party platform.